**Messages usage report: how do I set the date range?**

On the Claude API's legacy `GET /v1/organizations/usage_report/messages` endpoint, pass `starting_at`, which is required, as an RFC 3339 timestamp. You get the time buckets that start on or after it, and each bucket is snapped to the start of the minute, hour or day in UTC. To close the range, add the optional `ending_at`, also RFC 3339, and only buckets that end before that time come back.

```bash
curl -G https://api.anthropic.com/v1/organizations/usage_report/messages \
    -H 'anthropic-version: 2026-10-21' \
    -H "Authorization: Bearer $ANTHROPIC_API_KEY" \
    -d 'starting_at=2025-08-01T00:00:00Z' \
    -d 'ending_at=2025-08-05T00:00:00Z'
```

This endpoint is part of the legacy Usage and Cost API, so new integrations should use `GET /v1/organizations/analytics/usage`.